**Our existing workspace is on Legacy ZDR and is getting its first EFS bucket. Does Anthropic retain more of its data while the switch is still propagating?**

On Claude Platform, it doesn't. When an existing workspace on Legacy Zero Data Retention (ZDR) gets its first customer-owned bucket for Enterprise Frontier Safeguards (EFS, in beta), Anthropic retains no more of that workspace's data than on Legacy ZDR until the change takes effect.

This case is an exception to the general behavior, in which a workspace's Sealed Safety Data might go to Anthropic-managed storage until the change has spread. The exception has three conditions: the workspace is on Claude Platform, it already exists on Legacy ZDR, and this bucket is its first.